`async_mcp_tool()` in the Anthropic Python SDK converts a Model Context Protocol (MCP) tool into a runnable tool that a Claude Managed Agents (beta) self-hosted worker accepts. Its counterparts are `mcpTools()` in TypeScript and `mcp.NewBetaTools()` in Go. Register the converted tools alongside the built-in toolset: `beta_agent_toolset_20260401()` in Python, `betaAgentToolset20260401()` in TypeScript, `agenttoolset.BetaAgentToolset20260401()` in Go. Below, `listed` is the result of `list_tools()` on the open `mcp_session`, and the lambda is the value for the worker's `tools` argument.

```python
mcp_tools = [async_mcp_tool(tool, mcp_session) for tool in listed.tools]
tools = lambda env: [*beta_agent_toolset_20260401(env), *mcp_tools]
```